**How to connect Slack to legal-builder-hub and read the status report**

The `legal-builder-hub` plugin (anthropics/claude-for-legal) can send notifications about new community skills and skill updates through Slack. Slack is optional. Browsing, installing, QA and updating all work with file access alone. What Slack changes is timing: with it, notifications arrive in real time; without it, update notices appear the next time you run `/legal-builder-hub:registry-browser` or `/legal-builder-hub:auto-updater`.

**Step 1. Add the connector.** The plugin's `cold-start-interview` skill gives these example instructions:

- In Claude Cowork, open Settings → Connectors → Add → Slack and sign in.
- In Claude Code, add the Slack MCP to your config, or use `/mcp`.

**Step 2. Run the integration check.** The check is part of the setup interview, and the `--check-integrations` flag re-runs only that part:

```
/legal-builder-hub:cold-start-interview --check-integrations
```

**Step 3. Read the symbol.** The skill separates two states. A connector listed in `.mcp.json` is *available*, and a connector that is actually responding is *connected*. It tells Claude to report one of three results:

- ✓ means connected. Claude is to show it only after a simple MCP tool call, such as a list or a search, returned successfully.
- ⚪ means "configured but not verified", used when Claude has no way to test the connection. Open your MCP settings to confirm.
- ✗ means not found, and the report names the manual fallback and explains how to connect.

A Slack entry in `.mcp.json` is never enough for a ✓, because the skill forbids reporting success on configuration alone.